Two details close out the record of a Claude Office add-in deployment: the path of the final manifest and the assignment scope chosen on the Microsoft 365 Admin Center's Users screen (for example **Entire organization** or **Specific users/groups**). Both get appended to the setup log, `~/Desktop/claude-for-msft-365-install-setup.md`, the file Claude reads first when a prior run may be resumed. Writing them is the last action that the `/claude-for-msft-365-install:setup` wizard assigns to Claude.